To get requests onto Claude API version `2026-10-21` from code built on an Anthropic SDK, upgrade the SDK package. Each language has a first release that uses `2026-10-21`, such as 1.0.0 of the TypeScript `@anthropic-ai/sdk` package, and that release is the one to move to. The reason is how SDKs pick an API version: requests go out with whichever version was current at the time the SDK's major version came out. On Amazon Bedrock, `2026-10-21` works only with Claude 4.7 and later models.